Beginners on an aquarium care app ask why their water turned cloudy. The app's prompt says only "Help with fish tanks," and the team liked the replies it got from Claude Haiku 3. After pointing the Messages API calls at Claude Haiku 5.5, they find the answers briefer than new hobbyists need.

The prompt is the thing to revisit. Claude 4 and later models, Claude Haiku 5.5 among them, have a more concise, direct communication style and need explicit direction. A migration from Claude Haiku 3 or Claude Haiku 3.5 should therefore include a review of existing prompts, with the desired behavior spelled out:

```text
The reader is new to fishkeeping. Explain the likely cause in two paragraphs, list the steps to fix it in order, and end with one prevention tip.
```

The team should give every other prompt in the app the same review.